Nadia hit her claude.ai usage limit just before leaving the office. Claude Code said it would continue automatically, so she closed her laptop lid with the session open and took the train home. Two hours later she opened the laptop and found the task untouched, with this as the first line at the bottom:

```text
Your usage limit has reset
```

Claude Code's automatic continue (v2.1.234 or later, interactive sessions signed in with a claude.ai subscription) treats a long sleep differently. If the computer slept for more than about 30 minutes and the limit reset during that sleep, Claude Code shows this message and waits. Nadia presses `Enter` to continue the task.

No keypress would have been needed after a shorter sleep, or after a sleep that ended before the reset. In those cases Claude Code continues on its own.